A test that fails before a change and passes afterward is expected for every behavior change in the Anthropic SDK for TypeScript. A tripwire test is expected for a list written by hand that repeats fields, variants or names also carried by generated code, if leaving out a member would cause a bug. Reviewers raise the absence of either test as Important, and they do the same for a fix that reaches only one copy of duplicated logic. These instructions are in REVIEW.md of the anthropic-sdk-typescript repository.